The terms "client tool" and "server tool" name the main division in Claude API tool use, the feature that lets Claude call functions. They describe the place of execution. A client tool's code runs inside the developer's application, as with a user-defined `get_weather` function. A server tool's code runs on Anthropic's infrastructure, as with `web_search`. Location of execution is the primary way in which Claude's tools differ from one another.